`callTool` and `approvedByUser` are the two functions you write for the Claude Managed Agents reference custom tool loop in TypeScript: the first runs a custom tool, the second asks your user to approve a call. Besides the tool name and input, each receives an `AbortSignal` as its third argument and should stop when the signal aborts. Below, `call` is the tool use event.

```typescript
const approved = await approvedByUser(call.name, call.input, signal);
const text = await callTool(call.name, call.input, signal);
```